A marketer at a small skincare company asks Claude to pull a rival's ads for inspiration, and the lookup in the competitor ad library comes back empty. The QuickDesign skill, published in the anthropics/claude-plugins-community repository, has a reference rule for this case: `quickdesign spy brands --search "<X>"` returning no results from Spy Brands, QuickDesign's library of competitor ads.

The rule keeps Claude from stopping at the empty result and sets out three moves. Claude first confirms through `AskUserQuestion` that the marketer wants the brand added. It then resolves the brand's Facebook page by scraping the homepage, falling back to a web search, and finally asking the user. With that input in hand, it registers the brand:

```bash
quickdesign spy add <fb-input>
```

The confirmation always comes first, because the add endpoint is paid and has no rate limit.